RFC 9162 defines the consistency proof that a verifier checks when an Access Transparency transparency log (beta, Compliance API) has grown since the last run. The proof runs from the tree size and root hash the customer saved to the new tree size and root hash. Those new values come from the latest checkpoint, the signed commitment to the log's entries, which is delivered in the same response as the proof itself.